Users of an online chess club keep writing in about how hard or easy it is to choose a password. Dmitri, who runs the club's site on Stytch, cannot remember what the current rules are and wants to check them before he changes anything.

The setting he is after is the password strength configuration, and the Stytch MCP Server can both read and set it. That server is provided by the Stytch plugin in the Claude marketplace and enables AI assistants to programmatically manage a Stytch Project. Two tools apply:

```
getPasswordStrengthConfig
setPasswordStrengthConfig
```

`getPasswordStrengthConfig` reads the configuration, which tells Dmitri what is in place. `setPasswordStrengthConfig` sets it. He would have the assistant run the get tool first, decide on the change, and then apply it with the set tool.